# Design note: how AI Fluency for Scientists builds checking into delegation

AI Fluency for Scientists (beta), a Claude Academy course for life scientists, sets three learning outcomes. Learners should be able to get help analyzing sensitive data while keeping the data unshared. They should be able to request checkable answers, meaning answers that show their code, assumptions and sources. They should also be able to hand off an entire workflow and test whether the result deserves trust. Two of the three outcomes concern verifying what an AI produces.

**Why hand off a workflow at all.** The course reasons that chat ties the time savings to the user's presence, because the user directs each step. Its part on working agentically teaches handing over the whole workflow, together with how to know whether the result can be trusted. Two products come out of it: a skill that has been tested and does part of the learner's work as the learner would, and an agent that reports weekly on the learner's field.

**Why a personal benchmark.** New models arrive often, and public scores reveal little about how a model handles one scientist's tasks. The course has each learner create a benchmark of their own, a repeatable measure of whether AI is improving at the tasks that matter to them. Learners also decide in advance what they will do when it does improve. With the benchmark in place, telling whether a newly released model is better at their work takes minutes.